**A 500 error before any meeting exists**

Sam volunteers on the website of a community choir and is trying the Node.js example from the partner-built Zoom plugin's REST + webhooks chaining guide to schedule rehearsals. His first request to `/api/meetings` returns a 500 with `missing_host_user_id`.

He never said whose meeting it is. The example reads the host from `ZOOM_HOST_USER_ID`, which is required for server-to-server (S2S) meeting creation, and returns that error when the variable is unset. The guide warns not to rely on `me`. With the variable set, the example POSTs JSON with a Bearer token to `https://api.zoom.us/v2/users/{hostUserId}/meetings`:

```js
const body = {
  topic: req.body.topic || 'Auto Meeting',
  type: 2,
  start_time: req.body.start_time,
  duration: req.body.duration || 30,
  timezone: req.body.timezone || 'UTC',
};
```

`type` is fixed at `2`, `duration` defaults to 30 and `timezone` defaults to `UTC`. On success the endpoint answers 201 with Zoom's response data.